A media company's backup service runs several workers at once: one for events, one for the user roster, and two for session transcripts. The developer gave each worker its own allowance, and now the workers hit 429 Too Many Requests when they overlap.

The allowance is pooled. All Compliance API endpoints under `/v1/compliance/*` share a rate limit of 600 requests per minute for each parent organization, the top-level container of a Claude Enterprise tenant. For a standalone Claude Console organization, one with no parent, the limit applies for each organization.

Session endpoints differ from each other. Local session endpoints, which return transcripts from users' machines, count only against the shared limit. Remote session endpoints carry a second request budget on top of it.

She routes all workers through one throttle held within 600 requests per minute and paces the remote-session worker separately as well.